**Consistent with, or departing from, an earlier triage**

New facts, a different scope, or a contract term that changed the picture are the example reasons a Data Processing Agreement review can give for departing from an earlier triage of the same activity. Otherwise the review says it is consistent with that finding. In both cases the earlier output is cited with its date and its risk level. Claude receives this instruction from the `dpa-review` skill in the privacy-legal plugin of Anthropic's anthropics/claude-for-legal repository, and it applies whenever a prior output turns up in the outputs folder.